Claude Code changed its default model for two subscription plans when Anthropic released Claude Opus 5.5: the Pro and Team Standard plans switched to defaulting to Opus. A default model is the one that is used when the user has not chosen another. Anthropic's wording at release was "In Claude Code, Pro and Team Standard plans now default to Opus".